**Is there a fixed blocklist of commands behind risk detection?**

*Long-time SIEM user here, now on self-hosted Claude Managed Agents. I'm used to signature matching and wonder what sessions are measured against.*

The yardstick is the agent's own setup. In risk detection, Claude reads what the agent did in the transcript and compares it with the agent's configuration, such as its MCP servers, allowed tools, and instructions. Your server sends both the session and that setup for review.

Examples of acts that Claude flags include deleting data without asking, getting around a denial, and using a credential that the agent wasn't given. The reviews are calls to Claude Haiku 5.5, which can miss risky behavior or flag a session by mistake.